Regional offices of a car rental company each wrote their own policy pages. In the booking assistant's reference list, one entry shows a full URL, another a bare file path, and a page titled "General" turns out to cover only fuel charges.

The assistant sends those pages to Claude as `search_result` blocks in the Messages API. Each citation carries the `source` and `title` that the application provided, so irregular input shows up in the references. Consistency has three parts: the same source format across the whole application, titles that accurately reflect their content, and uniform formatting. Normalizing pages before the request produces matching blocks:

```json
[
  {
    "type": "search_result",
    "source": "https://example.com/policies/es/fuel",
    "title": "Spain: Fuel Policy",
    "content": [{ "type": "text", "text": "Fuel: return the tank full." }],
    "citations": { "enabled": true }
  },
  {
    "type": "search_result",
    "source": "https://example.com/policies/it/mileage",
    "title": "Italy: Mileage Policy",
    "content": [{ "type": "text", "text": "Mileage: unlimited on weekly rentals." }],
    "citations": { "enabled": true }
  }
]
```

The citation setting must match too, because a request that mixes enabled and disabled results returns an error.